# Environment caching in Claude Code cloud sessions

Every Claude Code cloud session runs in a cloud environment, and an environment can define a setup script: Bash commands that prepare the virtual machine before Claude Code launches. Environment caching spares most sessions from running that script at startup.

The first session started in an environment runs the script. Anthropic then snapshots the filesystem and uses the snapshot as the starting point for later sessions, which begin with dependencies, tools, and Docker images already on disk and skip the script. There is no setting to turn on and there are no snapshots to manage. The condition is time: setup that exceeds roughly five minutes leaves the environment uncached.

Because the cache records files, it preserves only what the script wrote to disk. Installed packages, pulled Docker images, and written files reach new sessions. A database that the script started, a `docker compose up` stack, or any other background process does not. Such processes have to be started in each session, either by asking Claude or through a SessionStart hook, a command that Claude Code runs whenever a session starts or resumes.

A cache is not permanent. The script runs again to rebuild it in cases such as an edit to the setup script, a change to the allowed network hosts, or expiry after roughly two days.

Existing sessions follow a separate rule. In an Anthropic-hosted environment, a session's VM pauses after a period of inactivity, and restoring it does not run the setup script. An edited script therefore reaches such a session only when its VM was reclaimed and is rebuilt. For an immediate effect, run the commands in the session or start a new one.